**How long Claude Code waits for response headers on the first attempt**

Claude Code sends a request to the direct Anthropic API and hears nothing back: by default it gives up on that first attempt after 180 seconds, extended by one second for each 32KB in the request body. The base is 300 seconds instead on Claude Platform on AWS and, once enabled with `CLAUDE_ENABLE_BYTE_WATCHDOG_BEDROCK=1`, on Amazon Bedrock, with the same size allowance. The timer behind this abort, triggered by missing response headers, is the first-byte deadline.